**Briefing: reading the marketplace listing for Theme Examples**

*What the plugin is.* Theme Examples is described in the Claude marketplace as "An example plugin to read, copy and change". Its content is visual: thirty-eight animated backdrops that sit behind the chat in the Claude desktop app, with frosted-glass panels.

*Where it is filed.* The listing places Theme Examples in the category named Claude settings, and it carries an "Add to Claude" link that opens in a new tab.

*What the developer tier says.* The developer tier shown for Theme Examples is Verified. In the Claude plugin marketplace, that label has a specific meaning: Verified plugins come from developers whose identity Anthropic has verified. The statement concerns who the developer is, and the party that did the verifying is Anthropic.

*What is included.* Under the heading "What's included", the listing shows one entry, `register.tsx`, and labels its type as Hook. Because Theme Examples is offered as an example to study and modify, a reader who wants to copy or change it will find `register.tsx` as the component that the listing names.

*Summary of the listing fields.* The name is Theme Examples, the category is Claude settings, the developer tier is Verified, and the included component is the hook `register.tsx`.